Someone who steals a write credential for the Claude Admin API's IP allowlist endpoints (beta) needs no listed address to use it during a period when the allowlist is off. They can alter the ranges from anywhere, and their version becomes the enforced list as soon as an admin or owner switches the allowlist on in settings. For that reason, inspect every range first. A read of the list shows the off state as an `enforcement` value of `{ "type": "disabled" }`.